**Can Claude Code connect to a remote MCP server over HTTP with OAuth?**

*Someone on my team insists Claude Code only handles SSE for remote Model Context Protocol (MCP) servers and has no OAuth support. We want to expose ours over Streamable HTTP. Is that a dead end?*

Your teammate's information predates June 2025. Claude Code 1.0.27, released June 18, 2025, added support for Streamable HTTP MCP servers and gave remote MCP servers OAuth support over both transports, SSE and HTTP. The same release also made MCP resources available through @-mentions.

A week afterward, version 1.0.35 (June 25, 2025) added support for MCP OAuth Authorization Server discovery. Streamable HTTP with OAuth has been a supported combination since 1.0.27, and authorization server discovery since 1.0.35.